A chief of staff at a mid-sized nonprofit is deciding whether to limit AI to a pilot group or open it to all employees. She wants to hear how a peer organization handled it.

Braven gave its account on Anthropic's Claude for Nonprofits page. It said it wants to use AI effectively and called Claude "a key lever in how we're getting there." Braven described three steps it took: everyone in the organization has access to Claude, it ran its own training, and its IT team built Claude skills that the whole organization now shares. It also explained its reasoning. Braven said it believes the best way to harness AI for good is to use it itself and to constantly test and learn what works and what doesn't.